Before recommending a tool to staff, a school's head of teaching and learning wants a full inventory of what comes with Oak's add-on for Claude. Colleagues will ask whether it covers planning, pupil errors or accessibility.

The Oak National Academy plugin for Claude includes seven named items:

- `audit-sequence` and `sequencing-auditor` check draft plans or sequences against Oak's sequenced units.
- `find-misconceptions` and `misconception-miner` surface pupil misconceptions for a topic.
- `oak-accessibility` makes artefacts meet WCAG 2.2 AA and audits existing ones against it.
- `oak-curriculum-principles` applies Oak's six curriculum principles.
- `oak-curriculum-principles-mcp-enabled` grounds those principles in Oak's live curriculum data through the Oak Curriculum MCP server.

She can therefore tell staff that the plugin addresses sequencing, misconceptions, accessibility and curriculum principles, and give them the exact name of each item.